**The `stop_details.resumption` field**

`stop_details.resumption` is the field of a Claude API response that holds the resumption token when Resumable Messages (beta) pauses a turn. On a paused response it has the type `available` along with the token. The token stands for the incomplete block, meaning the block that was still being written when the response stopped. A client places the token in the `resumption` parameter of its next request to continue the turn.